**`claude_code_desktop_bypass_permissions_enabled` and `claude_code_desktop_auto_permissions_enabled`**

These two update types record changes to an organization's permission mode settings for Claude Code Desktop. `claude_code_desktop_bypass_permissions_enabled` covers bypass-permissions mode, and `claude_code_desktop_auto_permissions_enabled` covers auto-permissions mode. Both appear in the `updates` array of `claude_organization_settings_updated` activities, which the Compliance API returns from `GET /v1/compliance/activities`. Each has an optional `current_value` and `previous_value`, holding a boolean or null.

```json
{
  "type": "claude_code_desktop_bypass_permissions_enabled",
  "current_value": false,
  "previous_value": true
}
```